An operations lead at a small museum is deciding whether her marketing colleague should add an email app to Claude. Before agreeing, she wants to know how many actions it exposes and whether any relate to checking a campaign before it goes out.

The Constant Contact app's listing in the Claude marketplace answers the first question with a count: it lists 14 tools, meaning the named operations that the app provides. The first three on the list are:

```
check_campaign_schedule_readiness
get_campaign_html_preview
public_render_subject_line_score
```

Their names refer to a campaign's readiness for scheduling, an HTML preview of a campaign and a subject line score. The other eleven tools of the Constant Contact app have names that concern addresses, lists, contacts and email campaigns.